**Python `with` block holding both toolsets**

A single `with` statement opens the beta browser and computer toolsets in the Claude Python SDK. Inside it, `tool_runner` receives both instances. Each `stream` from the loop yields a response via `get_final_message()`, and `run_tools_eagerly=True` allows a call to begin before the response ends. `MyBrowser` and `MyDesktop` are your driver classes; `client`, `backend`, `display`, `url_policy`, and `confirm` are also yours.

```python
with (
    MyBrowser(backend, url_policy=url_policy) as browser,
    MyDesktop(display, confirm=confirm) as desktop,
):
    runner = client.beta.messages.tool_runner(
        model="claude-opus-5-6",
        max_tokens=1024,
        tools=[browser, desktop],
        messages=[
            {
                "role": "user",
                "content": "Copy the heading on example.com into the open text editor.",
            }
        ],
        stream=True,
        run_tools_eagerly=True,
    )
    for stream in runner:
        print(stream.get_final_message())
```